# Responding to a block in Claude Code's auto mode

In auto mode, Claude Code skips routine permission prompts and relies on a classifier to review tool calls. The classifier sometimes stops an action that the user did intend, and Claude Code offers ways to continue.

The first is the prompt itself. When Claude stops and a prompt reading `Blocked by auto mode` appears, the user can allow the action there, and Claude can then retry it. For a shell command, choosing **Always allow** can go further: Claude Code can also add a permission rule covering that exact command.

The desktop app offers a conversational route as well. The user names the action and its specifics in the next message, which lets Claude retry it.

Lasting fixes start from what the block means. A `Blocked by auto mode` line, as opposed to text that reports a problem with the classifier itself, says that the classifier judged the call unsafe. Three remedies match three needs. A destination that Claude requires throughout the task, such as a package registry, an internal domain or a repository host, belongs in `autoMode.environment`, the settings list that describes trusted infrastructure to the classifier. A command that should be allowed from now on calls for an `allow` rule. A single intended action needs only a statement of intent in the next message, followed by a retry.

In the CLI, both the environment entry and the `allow` rule can be added from the **Auto mode** tab of `/permissions`, which appears only when auto mode is available to the session. The desktop app has no such tab. In a local, WSL or SSH session there, the user edits the `autoMode` block in `~/.claude/settings.json` on the machine or WSL distribution where the session runs.